Glob, Claude Code's tool for finding files by name pattern, accepts standard glob syntax, including `**` for recursive directory matching. For example, `**/*.js` matches all `.js` files at any depth, `src/**/*.ts` matches all `.ts` files under `src/`, and `*.{json,yaml}` matches `.json` and `.yaml` files. Results are sorted by modification time and capped. When the cap is hit, Claude sees a truncation flag in the result and can narrow the pattern. Glob is a default tool on Windows but not on macOS, Linux, or WSL.